# What a federation issuer's attributes say about token acceptance

In the Anthropic Terraform provider (public beta), the `anthropic_federation_issuers` data source reports several conditions that govern tokens from each federation issuer. These tokens are JSON Web Tokens (JWTs), also called assertions, and they carry named fields called claims.

Identity comes first. Every issuer has an `id`, which is its tagged ID, and a `name`, which is a slug that an admin chose. The attribute that tokens are compared against is `issuer_url`: it is the value of the `iss` claim, and an incoming JWT must match it exactly.

Signatures depend on keys. The `jwks` attribute describes how signing keys are obtained for signature verification, through three nested read-only attributes: `discovery`, `explicit_url` and `inline`.

Lifetime is limited by `max_jwt_lifetime_seconds`, the largest permitted spread between the `iat` (issued-at) claim and the `exp` (expiry) claim. Its range is 1 to 176400 seconds, so the ceiling is 49 hours. Both claims must be present in an assertion, and one that lacks `iat` is rejected.

Reuse is covered by `check_jti`, a Boolean that shows whether the jwt-bearer exchange enforces JTI single-use, meaning replay protection, for the issuer's tokens. The check reaches only assertions that carry a `jti` claim. A token without that claim is accepted with no single-use enforcement. The two missing-claim cases therefore end differently: an absent `iat` causes rejection, while an absent `jti` only removes the replay check.

Archiving affects the issuer as a whole. Once `archived_at` is set, all rules that reference the issuer reject token exchange.